**If I send a garbage user profile ID, does Claude just ignore it and treat the request as unattributed?**

On the platforms that check the ID on every request, it gets rejected. Those are the Claude API, Claude Platform on AWS, Claude Models on Google Cloud (Anthropic managed), and Microsoft Foundry deployments hosted on Anthropic. Each validates the user profile ID, the `uprof_` value naming your end customer, and returns a `400` error of type `invalid_request_error` when the check fails. A malformed ID is one cause.

You can use this to test a code path. Send one request with a malformed ID such as `not-a-profile`, then the same request with a real ID. A `400` followed by a success shows that the API reads the ID on that path.